Wedding-playlist requests never look alike: one couple wants 1970s funk checked for tempo, and another wants songs in three languages. The developer of the playlist app cannot predict which helpers a request will need, and she wonders who would write their instructions.

Inline agents in Claude Managed Agents (beta, header `managed-agents-2026-04-01`) fit, because they are unsaved agents defined at the moment work is handed out. Who defines them depends on the route. Under `subagents`, the session's agent defines an inline agent when it delegates a task. Under `workflows`, the workflow, a program that runs many agents in the background, defines them and writes a system prompt for each.

Both routes are on by default with this block:

```json
{
  "multiagent": { "type": "multiagent_20261001" }
}
```

Inline agents use the model, tools, MCP servers and skills of the session's agent. On Amazon Bedrock, the block accepts only the `coordinator` type.